Kenji, a designer, must decide how each action of an agent should look in a chat and wants a working example. The assistant-ui Managed Agents quickstart in anthropics/claude-quickstarts gives each tool a card, registered in `components/tool-uis/` as a render-only assistant-ui toolkit, with no client `execute` and no build plugin.

- `bash` is a terminal: the command, the approval gate, then stdout, with error output in red.
- `web_search` shows the query as a chip and `search_result` blocks as source cards.
- `web_fetch` shows the URL, then a preview of what came back.
- `read`, `write`, `glob` and `grep` show the path or pattern with collapsible output.
- `edit` shows `old_string` → `new_string` as a unified diff through assistant-ui's `DiffViewer`.
- `show_chart`, a custom tool, draws an inline SVG chart.

Anything else, such as MCP tools or other custom tools, uses `ToolFallback`.